**When a .docx file contains pictures**

Plain-text conversion is the usual way to give Claude a .docx file, because the Claude Messages API `document` block doesn't support that format. A .docx file with images in it calls for a different step: save it as a PDF before sending it. The converted file gets built-in image parsing and can be a basis for citations, both through Claude's PDF support.